A payroll product runs its exports through a job queue whose states are "queued", "done" and "error". The developer copies those words straight into the tool answers that go back to Claude, and the requests are rejected.

With async tools on the Claude Messages API, the `status` field of a `tool_result` block takes exactly three values: `"running"`, `"completed"` and `"failed"`. Anything else returns a 400 `invalid_request_error` containing `Input should be 'running', 'completed' or 'failed'`.

Her code needs a translation step between the queue's vocabulary and the API's. An export that is still in progress is sent as `"running"`, a finished one as `"completed"`, and a broken one as `"failed"`. For the failed case, `content` must be non-empty text that says what failed, and `is_error` stays off any block that has `status`.